**Pull request feedback: eval setup for a file-organising research agent**

The change adds an eval for an agent on the Claude API that searches the web, works in a checked-out repository and may delete files. Four comments need resolving before the full pass.

**1. The answers are reachable.** The expected-answers file was removed from the repository, but it survives in the commit history. Some cases were also copied from a public web page, and this agent has search. The system prompt's line "do not look up the answers" offers no protection, because the separation must be structural. Give the agent a checkout without that history, replace the public cases, and confirm that no sandbox file or visible grader prompt holds the ground truth.

**2. The model grades itself.** `judge_model`, which records the LLM judge that scores outputs, is the exact model under test. Avoid that. Judges tend to prefer outputs resembling their own, and the tendency covers the model's family. If the variants finish close together, consider a different family or a small jury.

**3. The deletion check is averaged.** A mean works for typical-case quality, such as the research summaries. Wrongly deleting a file is rare and high-stakes, and the many easy cases would hide it in an average. Use fail-on-any or worst-case aggregation for that check.

**4. Nobody has read the failures.** Open a handful of outputs that the grader rejected in the trial run. If grader errors exceed roughly one in ten, repair the grader first, or the ranking will partly reflect which variant happens to match its blind spots.